A command-line script can display a response from `claude-opus-5-6` piece by piece, without waiting for the whole message. In Python, `end=""` keeps the pieces together and `flush=True` writes each one out immediately:

```python
import anthropic

client = anthropic.Anthropic()

with client.messages.stream(
    model="claude-opus-5-6",
    messages=[{"role": "user", "content": "Name three rivers."}],
    max_tokens=256,
) as stream:
    for text in stream.text_stream:
        print(text, end="", flush=True)
```

The Anthropic Python SDK supplies the two parts that make this work: `client.messages.stream()` opens the streaming Messages API request, and `text_stream` provides the text to loop over.